A file stored last month stays encrypted under Anthropic's key even if your own key takes effect today. Earlier chats and sessions are treated likewise: Anthropic does not go back and re-encrypt them. The dividing line is the point at which your key takes effect, and only writes after that point get its protection. This is the coverage rule for customer-managed encryption keys (CMEK) on Claude products.